Async behavior for a tool call on the Claude Messages API is chosen in the answer, through a `tool_result` block with `status: "running"`. The tool's definition has no part in it. This `run_tests` definition has only a name, a description and an input schema, and it needs no change for a call to it to become async:

```json
{
  "name": "run_tests",
  "description": "Run the test suite of one package. A run takes minutes.",
  "input_schema": { "type": "object", "properties": { "package": { "type": "string" } }, "required": ["package"] }
}
```

The request does also have to declare the wait tool in `tools`.